Every evening, Oleg, who manages a bicycle shop, runs a script by hand to total the day's sales. He also has a chat bot for customer questions that stops whenever he closes his laptop. He would like both to carry on without him.

These are two separate capabilities of Ample Computer, the Claude marketplace plugin for website and app hosting that Claude runs. The first is scheduled jobs: according to the listing, Claude can run a task on a timer, such as a report every night or a cleanup every hour. Oleg's sales total fits the nightly report pattern. The second is servers: Claude can create a server, run commands on it and keep bots and background workers running. His chat bot would live on such a server instead of on the laptop.